For readers who need to scan product results quickly, each metric gets one table row showing its name, current value, previous value, percentage change, target and a status label, filled in from this pattern:

```
| [Metric] | [Value] | [Value] | [+/- %] | [Target] | [On track / At risk / Miss] |
```

The column headers are Metric, Current, Previous, Change, Target and Status. In the metrics-review skill of Anthropic's Product Management plugin, this table is called the Metric Scorecard.